`BetaFallbackMessageIterationUsage` is an entry type in `usage.iterations` of the Claude beta Messages API. It reports token usage for the fallback-model attempt of a server-side fallback request. When a fallback hop's output is the returned message, the entry for the iteration that completed it carries this type in place of `message`. A declined hop produces `message` entries, as do the serving hop's earlier tool-loop iterations. The presence of this entry signals that a fallback model served the response.